**Moving bulk work to Message Batches under a customer-billing-only restriction**

*Hello! Anthropic set our organization so that it can only bill customers through linked billing. We have a big backlog and hoped to batch it, but creating the batch gives a 403 and no error code. Did I misconfigure something?*

Your configuration isn't the problem. An organization that Anthropic has limited to billing customers can't use Message Batches on the Claude API, and each attempt to create a batch returns `403 permission_error` without an error code.

In the linked billing beta, a request inside a batch can't bill a customer and has to be billed to you, while your organization can't pay for requests itself. Send the backlog outside Message Batches, as requests that your customer pays for.